**Glossary: shutdown terms for self-hosted workers**

These terms apply to self-hosted workers in Claude Managed Agents (beta), the processes you run to claim sessions and execute their tool calls.

**Cancel.** To stop a worker cooperatively. A worker canceled while a session is running shuts that session down before the process exits.

**Teardown.** The cleanup that a cancel triggers. With memory stores attached, the worker uploads files that are new or changed and removes the store directories. Deletions are not sent, so a memory that the agent removed stays in the store unless an earlier sync had deleted it there.

**SIGTERM and SIGINT.** The signals that should cancel a worker. The `ant` CLI catches both without configuration: it cancels an in-flight tool call, posts the error result and sets the work item to `stopped`.

**`EnvironmentWorker`.** The SDK's worker helper. It registers no signal handlers, so a standalone SDK worker process depends on a handler in your code to cancel it.

**Shutdown hook.** The place to cancel an SDK worker that lives inside a webhook server. The hook belongs to the server, and the worker must not take over the server's signals.

**Grace period.** The time between SIGTERM and a hard kill, which the worker uses to end its current tool call and upload memory changes. Docker allows 10 seconds by default before SIGKILL. Pass `--stop-timeout 60` to `docker run`, or `--stop-timeout 210` for a Python worker, or give your orchestrator's termination grace period the matching value.